# Risk register: MCP tunnel repairs that can cause a second failure

This register covers Claude Enterprise MCP tunnels on Helm or Docker Compose. A connect token is the credential the tunnel client uses, a setup token is the one setup uses, and an Owner is an Owner or Primary Owner in claude.ai.

| Action | Prompted by | Risk | Control |
| --- | --- | --- | --- |
| Revoking a wrongly stored key | `HTTP 401 Unauthorized` in the tunnel client's log | A setup token or other key stored as the connect token remains valid after replacement, and revoking it cuts off whatever else relies on it | Check the token's status on the tunnel's page, replace the connect token, look for other uses, then revoke |
| Revoking another tunnel's connect token | `invalid credential` | An install on that tunnel may use it | Replace the token in your install; revoke the old one on its own tunnel's page only if no install there uses it |
| Archiving a tunnel | Cleanup | Permanent; the client logs `invalid credential` | Recover by creating a new tunnel with the Helm or Docker Compose setup |
| Revoking a CA to make room | `maximum of 2 non-archived certificates` | Requests fail at once on installs that use it, until an Owner re-adds it or it's replaced | Revoke only an unused CA, continue setup, test with a tool call |
| Revoking a refused CA | `the CA that you supply is not usable` | Same outage | Only when a new CA is needed and no install uses the refused one; an Owner does it before the new CA is added, because two is the maximum |
| Copying a digest from an error | `chart reference digest mismatch` | The registry's digest can belong to a replaced chart | Compare version and digest with your records or the MCP tunnel releases page |

When `invalid credential` comes from a plan or compliance configuration that rules out tunnels, contact your Anthropic account team.